**So to get into the original Claude in Chrome preview, you had to go through a waitlist before you could install anything, correct?**

Correct. For the August 2025 research preview, Anthropic described three steps. People who wanted to take part first joined the Claude in Chrome waitlist at claude.ai/chrome. Once they had access, they could install the extension from the Chrome Web Store, and then they authenticated with their Claude credentials.

Those steps describe the limited pilot, and access widened afterward. Anthropic's updates say the extension reached all Max plan subscribers in beta on November 24, 2025 (Max then included what are now the Max and Ultra plans), expanded to Pro, Team, and Enterprise plans on December 18, 2025, and is now generally available.